**Those bracketed search lines in the quoting example**

*Anthropic's example for getting Claude Fable 5.1 to mark quotations starts its response with bracketed lines. Can I paste it as is?*

Change those lines first. The sample response opens like this:

```text
[web_search: Harbor Bridge closure Riverton Ledger]
[web_search: Harbor Bridge closure Coast Dispatch]
```

Swap in your own tool's name so Claude Fable 5.1 reads them as templated tool output and not as literal text to emit.

The remainder shows the behavior you want. It compares how two newspapers covered a bridge closure, organized by where they agree and differ, in the assistant's own indirect speech. Only one short phrase, "entirely foreseeable," appears in quotation marks. The whole example belongs in the system prompt, together with the user request and the rationale explaining why the response is correct.